An Admin API key scoped only to `read:org_audit` or `read:compliance_org_data` cannot be used to check a GitHub-hosted plugin marketplace. The key needs `read:plugins` or `write:plugins`. Those two scopes are the accepted credentials for `POST /v1/organizations/plugin_marketplaces/validate_repository`, named Validate Plugin Marketplace Repository, in the Plugins API. That API serves Claude Enterprise organizations and is unavailable to Claude Console organizations or to ones with HIPAA readiness enabled.